The `mcp.*` attributes on `agent.query`, the per-turn root span Office agents export to a custom OpenTelemetry collector, report MCP server status. `mcp.configured_count`, `mcp.connected_count` and `mcp.failed_count` count servers configured, connected and failed. `mcp.fetch_status` is `success`, `error`, `timeout`, `no_auth` or `not_attempted`. `mcp.fetch_duration_ms` and `mcp.fetch_http_status` describe the MCP registry fetch. `mcp.servers`, a [content] attribute (user-generated data), serializes server names, tool counts and error messages. These appear only for Claude account sign-ins, never on Bedrock, Vertex AI or gateway deployments.